# Transcript: a coding assistant edits one agent and asks before applying

*Jo asked a coding assistant to change the tool approval setting of a Claude Managed Agents agent. The repo is synced with `ant apply`, from Anthropic's `ant` CLI 2.18.0 or later.*

**Jo:** Drop the `permission_policy` line from the toolset in `agents/summarizer.md`.

**Assistant:** Deleting it is risky in two ways. `ant apply` can report no change and leave the old value on the server. Also, any other update to this agent can reset the key to its default, and the plan wouldn't show it. Writing `{}` isn't the answer either. For a key nested inside a field you spell out the full value you want, even when it equals the default. Which policy should it be?

**Jo:** `auto`.

**Assistant:** Then the frontmatter reads:

```yaml
tools:
  - type: agent_toolset_20260401
    default_config: {permission_policy: {type: auto}}
```

**Jo:** I also removed an old `metadata` key. Same problem?

**Assistant:** No. `metadata` is the exception, and deleting a key there does remove it.

**Jo:** Good. Run it on `.`.

**Assistant:** Do you want the whole tree applied? A directory argument is walked to every depth and picks up anything resembling a resource, including files from the upstream clone you may not have read. I'd name only the file I changed:

```sh
ant apply --dry-run -v agents/summarizer.md
```

**Jo:** Fine. Why does the plan list a skill and an environment too?

**Assistant:** A plan covers more than its arguments. Files referenced by the one I passed, here the skill, are applied in dependency order with their IDs filled in. Everything `claude-lock.json` already tracks is included too, and the environment shows a change I didn't write. I'm stopping here until you tell me whether that change should go out.